**STARTTLS support for risk detection email on a self-hosted server**

Risk detection email from a self-hosted Claude Managed Agents server needs a mail server and port that offer STARTTLS, which switches the connection over to TLS. Two changes can supply it when it's missing: moving to another port that has it, or moving to another mail server that has it. The error that calls for this change contains `the server does not offer the upgrade`, and a restart of the Managed Agents server completes the fix.